**Manual tool loop validation with `eager_input_streaming`**

A manual loop is one where application code, not an SDK tool runner, handles Claude's `tool_use` blocks. If its tools set `eager_input_streaming`, which streams input without Claude API validation, the loop must validate each input itself. In TypeScript:

```typescript
schema.safeParse(block.input)
```

Python code uses a pydantic model or explicit type checks. A failed validation gets exactly the same treatment as invalid JSON. Clients that read raw SSE (server-sent events) or use cURL should `JSON.parse` the accumulated fragments strictly, then validate.